**Q: Claude Code compacts my context automatically in long sessions. Can I change when that happens, or is switching it off the only choice?**

You have both options, through two keys. `autoCompactWindow` sets how full the context gets before Claude Code compacts, so it's the one to adjust when you want compaction at a different point. `autoCompactEnabled` is the switch that turns automatic compaction off or on.

Each key has the scope `Any file`. You can put them in user settings (`~/.claude/settings.json`), project settings (`.claude/settings.json`), or local settings (`.claude/settings.local.json`), and an organization can include them in the managed settings it deploys.